Older and newer entries in a chess-coaching site's access history begin with different bytes, so its developer starts drafting a lookup table of which format each record uses. That table is unnecessary. In the Access Transparency transparency log (beta), each event becomes a leaf entry, and the entry's first byte is its leaf version, which tells which set of fields the leaf commits to. A single log may mix several versions. A verifier handles this by rebuilding the candidate entries for an event and accepting the event when its inclusion proof matches one of them. The developer's actual obligation is narrower: keep `axt-verify`, Anthropic's open-source verifier, on a release able to rebuild the newest leaf version the log writes. A release lacking that support fails each event whose leaf has that version.